`client.Beta.Organization.Workspaces.RateLimits.Update` changes a workspace rate limit in the Anthropic Go SDK's beta API. It calls POST /v1/organizations/workspaces/{workspace_id}/rate_limits/{rate_limit_id} and returns a `*anthropic.BetaWorkspaceRateLimit`. Although the path holds two IDs, the method has only one positional string argument, and that argument is the rate limit ID, not the workspace ID. An `anthropic.BetaOrganizationWorkspaceRateLimitUpdateParams` value comes last.

```go
client.Beta.Organization.Workspaces.RateLimits.Update(ctx context.Context, rateLimitID string, params anthropic.BetaOrganizationWorkspaceRateLimitUpdateParams) (*anthropic.BetaWorkspaceRateLimit, error)
```